**Calling Approve Connector Request with curl**

Approve Connector Request is an Admin API endpoint that enables a directory connector for the organization and approves every member waiting on it. It takes a POST with no body and accepts an Admin API key with the `write:connector_requests` scope. The path carries the ID of the connector's directory listing (prefixed `mcpd_`). The Connectors API is in beta for Claude Enterprise organizations only, not Claude Console organizations or those with HIPAA readiness enabled.

```bash
curl https://api.anthropic.com/v1/organizations/connector_requests/$DIRECTORY_CONNECTOR_ID/approve \
    -X POST \
    -H 'Content-Length: 0' \
    -H 'anthropic-version: 2026-10-21' \
    -H 'anthropic-beta: ce-connectors-2026-09-16' \
    -H "Authorization: Bearer $ANTHROPIC_API_KEY"
```